Exams, interviews and a career all draw on understanding and skills that a student really has. Building them with AI demands more effort than using AI as a shortcut, and the return is real capability and confidence. That trade-off is emphasized in the lesson "AI as a learning partner", part of the AI Fluency for Students course on Claude Academy.